Filtering Prospector companies with `like` on a domain brings back unrelated companies, so the match has to be exact: `groupWebsite` `eq` the domain. Claude needs this query when it has found a person in Common Room's Prospector data and that person's employer has no record in Common Room. The properties to request are `description`, `employees`, `revenueRange`, `subIndustry`, `technologies` and `location`. The Common Room plugin's contact-research skill directs this lookup at the `ProspectorCompany` object.